# Questions and answers: environment updates on Google Cloud

**How is an environment updated on Google Cloud (Anthropic managed)?**

Call the beta Update Environment method through the Google Cloud address, which embeds the project, the `global` location, the workspace ID and the environment ID:

```bash
curl https://claude.googleapis.com/v1/projects/$ANTHROPIC_GOOGLE_CLOUD_PROJECT/locations/global/workspaces/$ANTHROPIC_GOOGLE_CLOUD_WORKSPACE_ID/invoke/v1/environments/$ENVIRONMENT_ID \
    -H 'Content-Type: application/json' \
    -H 'anthropic-version: 2026-10-21' \
    -H 'anthropic-beta: managed-agents-2026-04-01' \
    -H "Authorization: Bearer $(gcloud auth application-default print-access-token)" \
    -d '{
          "description": "Python environment with data-analysis packages."
        }'
```

**Which credential does that request use?**

It sends a bearer token printed by `gcloud auth application-default print-access-token`. The version header `anthropic-version: 2026-10-21` and the beta header `anthropic-beta: managed-agents-2026-04-01` accompany it.

**Can the description of an archived environment be fixed this way?**

No. Once an environment is archived, the Update Environment method refuses to change it and answers with HTTP 400 and the error code `environment_archived`.

**Where does that error code show up?**

Each of the method's specific codes is the value of `error.details.error_code` in the response body. A script that handles failures should read that field, because several codes share one HTTP status.

**What else can arrive with status 400?**

Besides `environment_archived`, the method's 400 codes are `invalid_config_type_change`, `claude_code_key_creator_not_member` and `organization_on_hold`.

**Is that the complete set of possible failures?**

It is not. The method has one 403 code, `environment_update_disabled`, and like any Claude API method it can also return the general HTTP errors.